Additional API Domains is a group of reference files in the `build-zoom-rest-api-app` skill of the partner-built Zoom plugin (anthropics/knowledge-work-plugins). The Zoom domains that it covers include Events, Scheduler, Tasks, Whiteboard, video management, Video SDK REST APIs, Marketplace app management, commerce and billing, Contact Center, quality management, workforce management, healthcare, auto dialer, number management, Revenue Accelerator, Virtual Agent, Cobrowse SDK, Cloud Room Connector and Clips. The Cloud Room Connector file is `references/crc.md`.